**Q: I figured I could pull Zoom attendee join and leave times once a quarter, since reports stick around for a year. Will that work?**

It won't for participant data, going by the data retention notes in the usage reporting guide of the Zoom plugin for Claude. The 12-month figure there applies to meeting and webinar reports. Participant reports have a much shorter window: they are available for 1 month after the meeting ends. On those numbers, a quarterly pull would still find the meeting and webinar reports but would miss participant reports for meetings that ended more than a month earlier. Participant data needs to be fetched within that month.